A developer's nightly export of Claude skill usage always stops at exactly 100 rows, although the company has several hundred skills. The export reads only the first page. The Claude API's beta endpoint `GET /v1/organizations/analytics/skills` is paginated, and `limit`, the number of results per page, defaults to 100. It accepts values from 1 to 1000.

To continue, the developer takes the `next_page` field from a response and sends it as `page`:

```
GET /v1/organizations/analytics/skills?date=2026-03-10&limit=1000
GET /v1/organizations/analytics/skills?date=2026-03-10&limit=1000&page={next_page}
```

`page` is an opaque cursor and not a page number, so the script passes the value along unchanged without building or parsing it. The endpoint is available on a Claude Enterprise plan and requires an API key with the `read:analytics` scope.